**Simulation and free trial credit tools for Claude**

A merchant's free trial credits are the subject named in the tool `get_merchant_free_trial_credits`, and a simulation is the subject named in `fetch_simulation`. The two tools are listed alongside others such as `create_order` and `get_refund` on the Claude marketplace. They belong to the Cashfree connector, which connects Claude with Cashfree for managing payments through natural conversation.